The Claude Console's Rate limits page (`platform.claude.com/spending/rate-limits`) serves two purposes for a Claude API organization. It shows the limits currently in force, and it is the place to contact sales when limits above the Scale tier are needed, which is what the Custom tier provides. On Claude Models on Google Cloud (Anthropic managed) and on Claude Platform on AWS, the step is different: use **Request higher limits** on the same page if that option appears.